# Sweep reporting: alternatives compared with the eval-audit-and-sweep conventions

Anthropic's eval-audit-and-sweep skill, written for the "Picking the Right Model" Code with Claude workshop, sets conventions for presenting a sweep, an eval run across cells of model, thinking and effort settings. Several of them replace another plausible choice.

| Alternative | What the skill says to do | Reason or detail |
|---|---|---|
| Plot total tokens per task | Plot average output tokens per task | A multi-turn agent's repeated system prompt dominates totals, squeezing all cells into a narrow band. |
| Join points in x-value order | Join them in effort order | Otherwise the line zigzags whenever cost or tokens aren't monotone in effort. |
| Plot every baseline cell | Drop redundant ones | A "no thinking, no effort" point is redundant once that model's full effort line is plotted. |
| Show error bars by default | Show the mean across trials | Error bars are added only if the user asks. |
| Deliver PNGs alone | Also emit `sweep_report.html` | Terminal image rendering is unreliable across harnesses and clients; HTML opens in any browser and is easy to share. |
| Crown one of two tied cells | Declare the tie | Name the tiebreaker, usually latency or the user's cost sensitivity. |

The report inlines the three plots as base64 images next to the per-cell data table.

Two further conventions govern the legends. Models lacking an effort axis (Haiku) are drawn as standalone points, one for each thinking state, and get their own entries. Each plot carries a series legend, one entry per model and thinking pair, headed "dashed = thinking on" because no other encoding is non-obvious, plus a small grey legend mapping marker size to effort.

When the cheapest model already reaches the ceiling, the recommendation must say so outright, since the skill regards that as the most actionable finding a sweep can yield.